A Model Context Protocol (MCP) server author who wants to tell large language models (LLMs) how to use the server effectively can do so in ordinary language. Specification version 2026-07-28 gives this guidance a place in the `DiscoverResult` returned by `server/discover`, though servers are not required to provide it. A weather server might fill in the field, named `instructions`, like this:

```json
"instructions": "This server provides weather and resource utilities."
```